The effort parameter (`output_config.effort` in the Messages API) controls token spending, and with tool use it affects both Claude's tool calls and the explanations around them. On models that support effort, such as Claude Opus 5.6, lower levels tend to make fewer calls, combine operations, act without preamble and confirm completion tersely. Higher levels might make more tool calls, explain the plan before acting, give detailed summaries of changes and include more comprehensive code comments.